**Q: In my claude.ai user settings, adding a plugin marketplace from our GitHub Enterprise Server only says "Marketplace couldn't be added". It worked for my teammates, so the connection can't be the problem, can it?**

It can, and it's the first thing to check. That generic error appears when your own GitHub Enterprise account isn't connected to Claude, even though the organization's GitHub Enterprise Server (GHES) instance is configured and other users are connected. From user settings, Anthropic's backend fetches the repository with the submitting user's connection.

On other claude.ai surfaces, "Repository not found. If it's private, GitHub access is required" on a GHES marketplace usually signals the same missing connection.

Open the repository picker on claude.ai/code, select the connect option for your GHES instance, and add the marketplace again. GHES support covers Team and Enterprise plans.